`responseValidation(true)` turns on upfront checking that Claude API responses are well-typed in the Anthropic Java SDK. It is available on two builders. On `RequestOptions.builder()` (`com.anthropic.core.RequestOptions`) it applies to the single request that receives those options. On `AnthropicOkHttpClient.builder()` it sets the default for all method calls made with that client.

```java
// Per request
Message message = client
    .messages()
    .create(params, RequestOptions.builder()
        .responseValidation(true)
        .build());

// Client-level default
AnthropicClient validatingClient = AnthropicOkHttpClient.builder()
    .fromEnv()
    .responseValidation(true)
    .build();
```